The maintainer of a Claude-based spreadsheet formula assistant has started adding code to her eval runner that updates a table of every case's score in every round, and it already disagrees with the raw results after a rerun. That code is unnecessary in the hill-climbing workflow of the Claude API skill (`/claude-api hillclimb`), which changes an app and re-scores it against a fixed eval each round. The working directory includes `trajectory/scores.tsv`, a cross-round view with one row per case and one column per round. Each cell is that case's mean score on the primary metric. The report builder derives the table from each round's `results.jsonl`, the file of per-case result rows, and the full and lite builders do so identically. The runner never writes it, so it can't drift from the results.